**On-call triage table: 400 errors after a proxy release**

Your team ships a new build of the proxy that relays other teams' Claude API traffic, and 400 errors appear on Claude Haiku 5.5 conversations. Haiku 5.5 has preserved thinking: altering the system prompt, tools or an earlier message can invalidate later thinking, and the request then fails the prefix check. Compare the release's diff against this table.

| What the release did | Suspect? | Reason |
|---|---|---|
| Removes the `anthropic-beta` header but forwards the body intact | Yes | `thinking.block_binding` needs the `thinking-binding-controls-2026-08-01` beta. The setting without the header earns a 400 error. |
| Merges `role: "system"` messages into the top-level `system` field | Yes | Relocating such a message invalidates the thinking already present in the conversation. |
| Re-signs expired file URLs that point to unchanged files | No | For a file sent by URL, the API compares the bytes it fetched, and those are identical. |
| Serves regenerated content at an existing file URL | Yes | The address matches, but the fetched bytes differ. |

The second row often looks like this in Python:

```python
for m in body["messages"]:
    if m["role"] == "system":
        body["system"] += "\n" + m["content"]
body["messages"] = [m for m in body["messages"] if m["role"] != "system"]
```

Revert it, and leave those messages where callers put them.

One mitigation to reject during the incident is suppressing the error so that dashboards turn green. Anything the proxy rewrites becomes a change to a caller's history, and callers might have no means of spotting or repairing it. Let the 400 error reach them.